**A colleague told me that HD in Zoom's web Client View means everyone gets 1080p automatically. Is that right?**

That's mistaken. `ZoomMtg.init()`, the setup call of the Zoom Meeting SDK Web Client View, has two separate video quality options. `enableHD` turns on 720p video, and it defaults to `true` from version 2.8.0 onward. The 1080p setting is `enableFullHD`, which applies to webinar attendees and defaults to `false`. On 2.8.0 or later, then, 720p is enabled without any configuration, while 1080p for webinar attendees has to be requested:

```javascript
ZoomMtg.init({
  leaveUrl: '/meeting-ended',
  enableFullHD: true
});
```